MCP tunnel upgrade commands in Claude Enterprise follow default conventions unless a step says otherwise. Helm commands use the file `values.yaml` and the name `mcp-tunnel`. An install that has a different name puts that name in place of `mcp-tunnel` in all of its steps and commands. Docker Compose commands run in the install's deployment directory. Argo CD and `kubectl apply` installs, Kustomize included, use the Helm instructions wherever their tool has no instructions of its own.